Hardware protection for a Claude customer-managed encryption key (CMEK) in Azure Key Vault comes in two forms: `oct-HSM` for 256-bit AES and `RSA-HSM` for RSA at 3072 bits or more. Software-protected `RSA`, also 3072-bit or larger, is the one type that works in either vault tier, and it's all that a `"standard"` vault offers. Both hardware-protected types need a vault whose `sku` is `"premium"`.